`contact_center_report:read:admin` is the classic Zoom OAuth scope associated with Zoom Contact Center's historical dataset APIs. Seven datasets are listed: engagement, disposition, queue performance, flow performance, agent performance, agent timecard and outbound dialer performance. The scope also covers List historical queue reports, List historical detail reports, List historical queue's agents reports, List historical agent reports by queue, List agent leg reports, List agent's status history reports and List agent's time sheet reports. The listing is in `classic-scopes.md` from the Zoom plugin in anthropics/knowledge-work-plugins.